`ANTHROPIC_IDENTITY_TOKEN_FILE` is one of five Anthropic federation variables that should be unset before the `ant` CLI is used with Claude Models on Google Cloud (Anthropic managed). The CLI can use these variables instead of the Google Cloud settings. If only some of them are set, it stops with an error. This shell command clears all five:

```bash
unset ANTHROPIC_FEDERATION_RULE_ID ANTHROPIC_ORGANIZATION_ID \
  ANTHROPIC_SERVICE_ACCOUNT_ID ANTHROPIC_IDENTITY_TOKEN \
  ANTHROPIC_IDENTITY_TOKEN_FILE
```